Not one edit could be told apart from the default in a particular climb on a Claude-powered app whose prompt generated the artifact under evaluation. The comparisons had all used a single baseline build as their reference. Two numbers explain the failure: rescore noise sat near ±1.4 on the train mean, while regenerating the artifact three times with the same prompt produced scores spanning ~7 points. The second figure is build variance, the score movement caused by the stochastic generation step itself.